**Division of labor: who does what before and after Enterprise Frontier Safeguards**

Enterprise Frontier Safeguards (EFS) lets an organization bring its own storage and do its own review. Comparing responsibilities shows which ones move to the organization and which remain with Anthropic.

**Detecting misuse.** This job belongs to Anthropic's automated safety monitoring in both arrangements. The systems check prompts and responses with no person seeing the content.

**Reviewing the findings.** In a workspace with Anthropic Human Review on, only a small, specialized team of approved Anthropic reviewers looks at what the monitoring finds, and that access lasts only as long as the setting is on. In a workspace configured with EFS, your own team gets a Safety Case to review, and Anthropic's team does not. One limit applies: requests sent through the Batch API can't be reviewed by your team.

**Holding and reading the safety data.** With customer-owned storage, the bucket is yours, but Anthropic's systems use it in both directions. They write your Sealed Safety Data to it, and they read that data back so that automated safety monitoring can run. For an Amazon S3 bucket, consult Anthropic's guidance on its calls in AWS CloudTrail.

**Why this matters on cloud platforms.** Suppose an organization runs on Claude Platform on AWS and wants Anthropic Human Review off. Using EFS is the only way to get that result, and the same is true on Claude Models on Google Cloud (Anthropic managed). On those platforms, turning review off therefore always comes with the review duty: the organization needs a team ready to handle Safety Cases, and it should learn how Safety Case review works before making the change.